`thinking: {type: "adaptive"}` asks Claude to determine for itself when and how much to think, but it isn't available on Claude 4.5 and earlier models. Those models support extended thinking alone, with the budget supplied by the developer in `budget_tokens`. Getting adaptive thinking requires a migration to a more recent model. Until that migration happens, leave the budget in the Claude API request, as in this Python SDK argument:

```python
# Keep on Claude 4.5 and earlier models
thinking={"type": "enabled", "budget_tokens": 10000}
```